The Loopio plugin for Claude is presented in Loopio's Claude Marketplace listing as a way to respond faster to entire RFPs (requests for proposal), security questionnaires and DDQs (due diligence questionnaires). Responses use approved content. According to Loopio, users can track progress and review results along the way, and they have visibility into the content sources that the answers are drawn from. The listing groups these points under the heading "Faster Responses."